A health economist building a payer value dossier, or a medical affairs team hunting for evidence gaps, needs clinical trial data. So does a regulatory affairs professional checking registration compliance or seeking precedent trials, and a protocol writer or clinical operations team choosing endpoints, drafting eligibility criteria and estimating how long enrollment will take. Pharmaceutical and biotech companies draw on the same registry to study competitors' pipelines and compare study designs. Claude supports all of these jobs through its ClinicalTrials.gov connector.